Traces for an Anthropic OpenTelemetry destination reach one of two addresses. Without a dedicated traces URL, the API posts them to the destination's base `endpoint_url` with `/v1/traces` added to the end. With one, the API posts to that full URL. The Anthropic Terraform provider reports this dedicated address, exactly as registered, in `traces.endpoint_url` of the `anthropic_beta_telemetry_destination` data source, and the attribute is `null` for a destination that doesn't have such a URL.